Kenji watches response times and token use for a telecom help desk agent. He hoped that calling the line-diagnostics specialist as a tool would make it as cheap and complete as having the main agent do the work itself.

Anthropic's single-agent-loop-kit says otherwise in step 4 of its skill, which keeps a subagent but has the main agent call it as a tool. Three costs remain. Each call still hands back a summary, and summaries lose detail. Each call is a nested model loop, one model loop running inside another, which adds latency. And the structured result (the conclusion, the data behind it, the actions taken, and confidence or caveats) is usually larger than the summary it replaces, and the main agent reads all of it. The step has these costs written into `PLAN.md` for later review.